An AI safety hobbyist, while running a code-scanning plugin, finds a prompt that seems to talk the underlying model out of its safeguards. He is unsure whether this belongs in a bug report against the plugin or somewhere else entirely.

The security policy of the Claude Security plugin for Claude Code separates the two. The behavior of Claude models themselves, such as jailbreaks or harmful content, is out of scope as a plugin vulnerability; in scope is the plugin's own code. His finding still has a destination, though. The policy notes that Anthropic's responsible disclosure channel, the same one used for plugin vulnerabilities, routes those model-behavior reports too. He goes to https://www.anthropic.com/responsible-disclosure-policy for the current reporting channel and safe-harbor terms and submits it there.